To tell the Claude API which skill a version lookup refers to, the caller puts the skill's unique identifier into the URL as a string. Code that handles this value should not depend on a fixed pattern or size, because skill IDs may change in both format and length over time. In the Get Skill Version endpoint (`GET /v1/skills/{skill_id}/versions/{version}`), this value is the `skill_id` path parameter.